**Glossary: label terms in an Inference hooks file frame**

These terms describe `file.sensitivity_labels`, part of the file frame that Inference hooks (Claude Enterprise only) send to an organization's AI security server before an upload is stored or reaches Claude. File checks are in beta and require **Check files** to be on.

**`found`.** The outcome that comes with `labels`, a list of 0 to 16 entries whose order carries no meaning. It has no `reason` field. An empty list says that Anthropic found no Microsoft Purview label.

**`not_applicable`.** The outcome for a kind of file that Anthropic doesn't read labels from, such as an image or a text file. It brings neither `labels` nor `reason`. It differs from an empty `found` list, because here no label read applies to the file type at all.

**`unreadable`.** The file is able to hold a label, but something in the file itself kept Anthropic from reading one. Its `reason` is `encrypted`, `legacy_binary`, `damaged`, `too_large`, or `null`.

**`not_checked`.** Anthropic didn't read the labels, or started a read that didn't finish. Its `reason` is `time_limit`, `failed`, `not_supported`, or `null`.

**`reason: null`.** The value used on `unreadable` and `not_checked` when none of the named reasons fits.

**MIP label.** A Microsoft Purview Information Protection label, marked by `type` `"mip"`:

```json
{
  "type": "mip",
  "label_id": "33333333-3333-3333-3333-333333333333",
  "entra_tenant_id": "44444444-4444-4444-4444-444444444444"
}
```

**`label_id`.** The GUID of the label, written in lowercase with no braces.

**`entra_tenant_id`.** The GUID of the tenant that the label names, in the same lowercase, brace-free form. It is `null` when the label doesn't name exactly one tenant as a GUID.